**Search, get, related, ask and delete conversation**

Solutions are the subject of three tool names in one Claude plugin: `search_aws_marketplace_solutions` for search, `get_aws_marketplace_solution` with the singular noun, and `get_aws_marketplace_related_solutions` for related ones. Two further tools fall outside that group, namely `ask_aws_marketplace` and `delete_aws_marketplace_conversation`. All five come from the AWS Marketplace plugin, which is listed in the Claude marketplace on claude.com.